**Where a Claude Desktop on 3P setting can be delivered**

Claude Desktop on 3P is the form of the Claude desktop app used in third-party deployments. Administrators control it with managed-configuration keys, and each key has an identifier, a name shown in the app and a category. Three delivery routes apply in general: a key can be set in an MDM (mobile device management) profile, set in the local configuration file, or returned from a bootstrap server. The exception is a key whose reference entry carries a label saying otherwise. A badge adds a further kind of deployment, so an Admin Console badge means that the key also works with the Admin Console.

The Capabilities category contains both badged and unbadged keys. These three carry the Admin Console badge:

- `organizationInstructions`, shown as "Organization instructions"
- `disableDeepLinkRegistration`, shown as "Disable claude:// deep-link handling"
- `claudeAiImport`, shown as "Claude.ai data import"

Three other Capabilities keys have no such badge: `requireCoworkFullVmSandbox` ("Require full VM sandbox"), `disableDeploymentModeChooser` ("Disable Claude.ai sign-in") and `deploymentMode` ("Deployment mode"). The second identifier is easy to misread, because it mentions a deployment mode chooser while the app names it after Claude.ai sign-in.

Part of the built-in browser group is unbadged as well. `builtinBrowserDataImportEnabled` appears as "Import cookies from other browsers" and `builtinBrowserSignInCodesEnabled` as "One-time sign-in codes". `builtinBrowserClientCertificateHosts` covers the sites allowed a client certificate in the built-in browser and preview panes. For all six unbadged keys, the listed routes are the MDM profile, the local configuration file and the bootstrap server, subject to any label on the individual key.